Since December 14, 2026, some Claude Enterprise admins have had a way to let Claude choose the model for their members' new chats automatically. Anthropic released this capability as a beta, and it is open only to eligible organizations, since not all Claude Enterprise organizations qualify. The feature that admins at those organizations can switch on is a model router called Auto.